# Questions and answers about a long-running search request

These answers concern the Claude Cookbook's agentic search harness, which calls the Claude Messages API through the Python SDK with `claude-sonnet-5-5`.

**What goes into each request, and how is it sent?**
The `request` dict has eight keys at the start: `model`, `max_tokens` (64,000), `tools`, `betas`, `thinking`, `output_config`, `context_management` and `messages`. The betas are `compact-2026-01-12` and `task-budgets-2026-03-13`.

```python
with client.beta.messages.stream(**request) as stream:
    response = stream.get_final_message()
```

**Why stream when only the final message is used?**
Streaming makes the client's read timeout a limit on each event and not on the complete response.

**Where is prompt caching switched on?**
It is set on the text block of the user message, with `"cache_control": {"type": "ephemeral"}`. That single marker activates caching for the whole request, and the server-side tool loop then caches between its iterations.

**Does the model think after every tool call?**
No. Under `thinking: {"type": "adaptive"}`, it can think when a tool result is surprising and skip the step otherwise.

**What does the task budget cover?**
`task_budget.total`, placed inside `output_config`, is the cumulative output budget for all turns and compactions together. Telling the model this number helps it spread its work out and not give up too soon. The harness sets `{"type": "tokens", "total": 3_000_000}`.

**Do all published scores use compaction?**
They do not. Compaction is the server-side step that summarizes history at a token threshold. The cookbook of June 25, 2026 noted that the latest Claude model card then reported BrowseComp with compaction at a 3M total budget and DeepSearchQA without it. A 1M-budget DeepSearchQA task fits in that model's 1M-token context window.